# How to turn on auto-review in Claude Science

Auto-review is a Claude Science feature that has Claude check its own work after finishing an analysis in which it ran code. The review compares Claude's answer, figures, and files with the code and output behind them. Claude then tries to fix serious mistakes, sometimes by running code again. The feature starts switched off.

**Cost warning:** auto-review draws down usage faster, usage credits included. Every review counts toward usage, and so does any fix that follows it.

## Step 1: allow it for the organization (Team and Enterprise only)

An Owner has to act first, since auto-review is off by default for the organization.

1. Open **Organization settings > Claude Science** at claude.ai/admin-settings/claude-science.
2. Turn on **Auto-review for Claude Science sessions**.
3. In an Enterprise organization that uses custom roles, also turn on **Auto-review** under **Claude Science in Claude** for each role that needs it.

Owners should expect faster usage draw-down for members who enable the feature, and the organization's spend can rise. Auto-review isn't available to every Enterprise organization yet.

## Step 2: turn it on for yourself

Either of two places works:

- Go to claude.ai/science and turn on **Auto-review**.
- In a chat, open the activity panel and select **Reviewer settings**, the icon beside **Review**. You can switch auto-review on or off there.

On Team and Enterprise plans, each member does this step individually after the Owner has allowed it.

## If you leave it off

The Reviewer can still be run on demand, both by people who keep auto-review off and by members who have no access to it.